Inspecting a response from a museum's collections assistant, a developer finds `tool_reference` blocks where full function schemas were expected. The developer starts on a helper that would look up each referenced function and send its schema back to `claude-sonnet-5-6` in a second request.

No helper is needed. Those blocks come from Claude Platform's tool search tool, which returns the tools that match Claude's search as references. The Claude API automatically expands them into full tool definitions, and Claude then selects from the discovered tools and calls them.

The expansion depends on what the request contains. The developer sends the complete definition of every tool in `tools` on each request, including those marked `defer_loading: true` for on-demand loading, together with a non-deferred search tool such as `tool_search_tool_regex_20251119`. This applies on Claude 4.5 and later models.